**Q: My understanding is that `/claude-for-msft-365-install:setup` is finished the moment I hit Finish deployment for the Claude Office add-in. Correct?**

Not quite; one action is left. As its last step, the setup wizard tells Claude to append two items to the setup log: the final manifest path and the assignment scope, meaning who the add-in was assigned to on the Microsoft 365 Admin Center's Users screen (such as **Entire organization**, **Specific users/groups** or **Just me**). The log lives at `~/Desktop/claude-for-msft-365-install-setup.md`. If that file exists, the wizard reads it first on a later run, so it can resume and skip completed steps.